# Questions and answers: Anthropic PHP SDK 1.19.0 and 1.20.0

The Anthropic PHP SDK (`anthropic-sdk-php`) released version 1.19.0 on 2026-12-09 and version 1.20.0 the next day, 2026-12-10.

**Which release introduced the `wait_20261101` tool?**
It came in 1.19.0 as part of async tools, together with `status` on tool results and `capabilities.async_tools`.

**Where does `async_tools` appear in Claude Managed Agents?**
Since 1.19.0 it has been a field on both sessions and deployments.

**What did Managed Agents custom tools gain?**
They gained `permission_policy`, also in 1.19.0.

**Can a PHP script work with connectors through the Admin API?**
Yes, from 1.19.0, which added three Admin API resources: Connectors, Connector Requests and Connector Request Blocks.

**What did the IP allowlist support cover?**
Version 1.19.0 supported reading the allowlist and replacing it.

**What was added for Claude Tag Bundles in 1.19.0?**
The release added endpoints for a Bundle's repositories and for its plugins.

**Is 1.19.0 enough for Project tags?**
No. Admin API support for Project tags arrived one release later, in 1.20.0.

**How could the usage and cost reports be sliced after 1.20.0?**
That version added two new ways to filter and group them: by claude.ai Project and by Project tag.

**An application needs async tools and cost grouped by Project tag. Which version should it require?**
It should require 1.20.0, since async tools were already present from 1.19.0 and Project tag grouping was not.